App integrations for App Attest, created in the Claude Console, register iOS and macOS apps to call the Claude API directly from the device. Each one takes an Apple Developer Team ID and at least one bundle ID, with a maximum of 32. The grouping matters at revocation: revoking an integration applies to every bundle ID it contains, and the action is permanent.